Some failures of a request that continues a server-stored conversation are fixed by starting over: send your saved history and the current messages in a fresh `thread={"type": "create"}` request. Hand-written code for message threads (Messages API beta `message-threads-2026-08-12`) does this replay for three values of `error.details.error_code`, namely `thread_already_continued`, `thread_continue_in_flight` and `thread_not_found`. The last is an exception when it directly follows a replay, because threading then stops. `thread_unsupported_request` also switches threading off, and every remaining error propagates to the caller.